**Q: I've run e-commerce systems for years, and my worry with agents is wrong prices and unauthorized refunds. What guardrails does Anthropic say come with Claude for commerce?**

Anthropic names three safety patterns that it says are built into Claude for commerce, its offering for building consumer and merchant AI agents. They are pricing and availability accuracy, cart and refund authority limits, and escalation to a human. The first two relate to the concerns about wrong prices and unauthorized refunds. Anthropic describes these as the safety patterns running today's largest commerce agents, a claim it makes on the Claude for commerce page on claude.com.